Check 5 (Optional context) in the modernize-preflight command of the code-modernization plugin asks two things. The first is whether production telemetry is available, either through a connected APM MCP server or as batch logs and runtime exports; having it enables the runtime overlay in the plugin's `assess` command. The second is whether `legacy/$system`, the folder holding the legacy code for the system named `$system`, is under git with real history, since change frequency sharpens risk ranking.